Olu is designing a database table to store the threads of his Claude Managed Agents sessions. He needs the column names and wants to know which columns must allow empty values.

Anthropic's example response for the beta List Session Threads endpoint (`GET /v1/sessions/{session_id}/threads`) shows the shape. A thread has `type: "session_thread"`, an `id` that begins with `sthr_` and a `session_id` that begins with `sesn_`. An excerpt:

```json
{
  "id": "sthr_011CZkZVWa6oJjw1rgXZpnBt",
  "archived_at": null,
  "created_at": "2026-03-15T10:00:00Z",
  "parent_thread_id": null,
  "session_id": "sesn_011CZkZAtmR3yMPDzynEDxu7",
  "status": "idle",
  "type": "session_thread",
  "updated_at": "2026-03-15T10:00:00Z",
  "workflow_run_id": null
}
```

The full object also holds three nested objects: `agent`, `stats` and `usage`. Since `archived_at`, `parent_thread_id` and `workflow_run_id` are null in the example, Olu makes those three columns nullable.